**Calling Test a Telemetry Destination with curl**

The Claude API's beta Test a Telemetry Destination endpoint can be called from curl with an empty POST to `api.anthropic.com`. The command sets `Content-Length: 0` and sends the API key as a bearer token. `$DESTINATION_ID` holds the ID of the telemetry destination.

```bash
curl https://api.anthropic.com/v1/organizations/telemetry_destinations/$DESTINATION_ID/test \
    -X POST \
    -H 'Content-Length: 0' \
    -H 'anthropic-version: 2026-10-21' \
    -H "Authorization: Bearer $ANTHROPIC_API_KEY"
```